Claude Desktop v20.10192.0, dated 2026-12-29, improved pasting from Word, Excel, PowerPoint, and web pages. Symbols such as μ stayed right in many more cases than before. The fix was not complete: some pastes could still change a symbol, for example turning 25 μg into 25 mg, so users were told to check units and doses in pasted text.